**Team memo: returning our Sign in with Claude app to ES256**

**Background.** Earlier we moved our Sign in with Claude app to RS256, believing that our login stack couldn't verify ES256 signatures on ID tokens. It can, so we plan to go back to ES256, the algorithm Anthropic uses for an app that has not been switched. Sign in with Claude is still in beta, and its behavior can change.

**Two separate changes are needed.** A setting in a library or service controls only which tokens it accepts. The algorithm that Anthropic signs with moves only when the app's switch in the Claude Console moves.

*Accepting side.* The Spring Security backend, which uses OAuth 2.0 login, gets a resolver that returns ES256 as the expected algorithm. The product that signs in through WorkOS gets ES256 in the WorkOS **ID token signing algorithm** field, under **Advanced settings** on the OIDC connection. That WorkOS field shares its name with the Console field but has no effect on Anthropic's signing.

*Signing side.* Someone with the Admin role in our Claude Console organization opens the app from https://platform.claude.com/customers/oauth-apps and goes to the **Settings** tab. The **ID token signing algorithm** field there is the one we set to **RS256** before clicking **Save changes** last time. Setting it to **ES256** switches the app back.

**What users keep.** The switch covers sign-ins and refreshes alike. It leaves `sub` unchanged and does not revoke refresh tokens.

**Timing risk.** A library that accepts a single algorithm might reject sign-ins while its setting and the token's algorithm disagree, so the two changes should be scheduled together.